**Where to look when earlier content no longer matches a thinking block**

Finding the edit that invalidated Claude's preserved thinking (on `claude-sonnet-5-6`, for example) takes two versions of the conversation: the one you just sent, and the one that existed when the affected thinking block was generated. Check `system`, `tools`, and `messages` in both, stopping at the location of the first reported block. When all the thinking blocks are reported, begin with `system` and `tools`. That location is the `path` of the first `prefix_binding_mismatch` entry in `input_transformations`, an array that the Claude API returns under the beta header `thinking-binding-controls-2026-08-01`.